Say your team calls its Helm release something other than `mcp-tunnel` while installing Claude Platform MCP tunnels (research preview) with programmatic access. Helm's `fullname` convention determines the setup ServiceAccount name, so look it up first:

```bash
helm template <release> ... | grep -A2 'kind: ServiceAccount'
```

Only then create the Workload Identity Federation rule. Its audience is the chart default `api.anthropic.com` and its scope is `workspace:manage_tunnels`. When both release and namespace are `mcp-tunnel`, no lookup is needed, and the subject is `system:serviceaccount:mcp-tunnel:mcp-tunnel-setup`.